# Glossary: names you meet when tracing Claude API calls from C#

OpenTelemetry describes a program's work as spans, and the Anthropic C# SDK emits spans for its Claude API calls. These are names that appear in tracing code, with where each comes from.

**Tracer provider.** The OpenTelemetry object that listens to named sources and passes their spans to an exporter. The Anthropic C# SDK offers no option for supplying one, so an `AnthropicClient` never holds a reference to a provider.

**`com.anthropic.sdk.csharp*`.** The source pattern for the SDK's spans. Each tracer provider that passes this string to `AddSource` gets those spans.

**`ActivitySource` and `Activity`.** Types in `System.Diagnostics`. An application starts its own spans from an `ActivitySource`, and `Activity.Current` gives the one that is active.

**`TraceContextPropagator` and `PropagationContext`.** Types in `OpenTelemetry.Context.Propagation`. They carry trace context into request headers when code reaches the Claude API without the Anthropic SDK.

**`OpenTelemetryContentMode`.** A type in `Anthropic.Core`. Its `Content` value makes traces record content. It is assigned three levels deep on the client, at `OpenTelemetry`, then `Traces`, then `ContentMode`:

```csharp
using Anthropic;
using Anthropic.Core;

AnthropicClient client = new()
{
    OpenTelemetry = new() { Traces = new() { ContentMode = OpenTelemetryContentMode.Content } },
};
```

**`OpenTelemetry = false`.** A second way to fill the same client property. It switches spans off for that single client:

```csharp
AnthropicClient quietClient = new() { OpenTelemetry = false };
```